**Plugins, MCP servers, and the Enterprise Admin Console**

The Enterprise Admin Console applies an organization's settings to Claude Code when developers sign in, but it can't install plugins or MCP servers for them in the terminal. Installing these for developers needs managed settings on the computer, such as a `managed-settings.json` file, an MDM profile, or a registry policy. An organization that can't do without its installed plugins or MCP servers keeps managed settings beside the console and doesn't remove them all.